Two shell steps turn a raw Claude Messages API reply into one unquoted piece of text. Step one stores the JSON by wrapping the usual cURL command, headers and body included, as `response=$(curl -s https://api.anthropic.com/v1/messages ...)`. Step two walks the `content` blocks, keeps those whose `type` is `text`, takes the earliest match and prints its `text` field. Leaving out `-r` would keep the JSON quotes around the output. The `jq` command for step two is:

```bash
echo "$response" | jq -r 'first(.content[] | select(.type == "text")).text'
```